**Can Anthropic keep information from my Claude account for research past the usual retention periods?**

It can, in anonymized or de-identified form. For users of Claude's consumer plans (Free, Pro and Max, and Claude Code used from accounts on those plans), Anthropic may anonymize or de-identify personal data for research or statistical purposes. When it does so, it may retain that information for longer. Anthropic's general rule for personal data is to keep it as long as reasonably necessary for the purposes and criteria in its Privacy Policy. More on its privacy practices is in that policy and in the Trust Center at https://trust.anthropic.com/.